**My understanding is that an agent using AgentMail can set up and tear down its own inboxes through tool calls. Is that right?**

Yes. The AgentMail connector for Claude, which gives AI agents their own email inboxes, covers the whole life of an inbox through five tools. An agent makes a new one with `create_inbox`, and a dedicated inbox can be created on the fly. It sees the existing inboxes with `list_inboxes` and fetches one with `get_inbox`. Changes go through `update_inbox`, and `delete_inbox` removes an inbox. Together these match the inbox capability that AgentMail exposes over MCP: create, list, get, update and delete agent inboxes.